An administrator at a claims-processing software company is about to accept Anthropic's Business Associate Agreement (BAA) and plans to forward the confirmation by hand to a colleague who files contracts.

On Claude Platform on AWS, the Anthropic-operated offering accessed through AWS, accepting the BAA in the Claude Console leads Anthropic to email a record of acceptance to the address given at account setup. The forwarding can be skipped: before accepting, the administrator can enter one additional address in the same domain as the setup address. That option is unavailable when the setup address belongs to a public email provider.

One condition can stop the email altogether. If any workspace has a customer-managed encryption key, Anthropic might not send the record. In that case the administrator should download the BAA from the **HIPAA compliance** card after accepting.